**Routing bulk reading to the low-cost agent on both delegation paths**

Reading consumes many input tokens and little hard reasoning, so it belongs on a smaller model whether the lead spawns a thread or starts a workflow run. Workflow runs handle work with many pieces, such as hundreds of documents, better than a roster does. Claude Managed Agents (beta) configures the two paths separately, so the worker's ID goes in twice: in `subagents` and in `workflows` of the `multiagent_20261001` block, each with `inline_agents` disabled. In this Python code, `worker` is the previously created low-cost agent.

```python
subagents = {"type": "enabled",
             "predefined_agents": [worker.id, {"type": "self"}],
             "inline_agents": {"type": "disabled"}}
workflows = {"type": "enabled",
             "predefined_agents": [worker.id],
             "inline_agents": {"type": "disabled"}}

lead = client.beta.agents.create(
    name="Research lead",
    model="claude-opus-5-6",
    multiagent={"type": "multiagent_20261001", "subagents": subagents, "workflows": workflows},
)
```